**Removing Confluence Cloud content permanently**

A plain delete request to the Confluence Cloud API does not erase content for good, since deletes are soft and send the item to the trash. Permanent removal is restricted to admins and applies only to content already sitting in the trash, so the item has to be trashed first. Anthropic's confluence-api skill, in the claude-tag-plugins repository, identifies the query parameter that turns a DELETE into a permanent deletion as `?purge=true`.